**Q: Autodesk Fusion is declared in the Claude for Manufacturing `.mcp.json`, and a colleague says it's set up. Doesn't onboarding count it as live? And will Claude try connecting it for me?**

Neither of those makes it live. The onboarding skill counts a connector as live only when its tools exist in the current session and return. A declaration in `.mcp.json` is not enough, and neither is someone saying that it is set up.

Claude does not try to connect it. Asked "did you try connecting it?", the skill has Claude answer no: "I didn't attempt a connection; connector auth is always owner-initiated." For a supported connector such as Fusion, the setup steps follow. For any other system, the reply is that connector options come at the end.